Claude for Outlook chat history is stored locally in the browser using IndexedDB, a browser storage mechanism. It is not synced across devices or browsers. Each history belongs to one combination of three things: the add-in surface (the Office app that the Claude add-in runs in), the user ID, and the organization ID. As a result, one person's Excel history and Outlook history are separate.